**Timeline: the five user checkpoints in an lbo-model build**

The lbo-model skill, found in the model-builder plugin of Anthropic's financial-services GitHub repository, instructs Claude to pause after each major section of a Leveraged Buyout (LBO) model and verify it with the user. The stops come in this order.

1. **Sources & Uses.** Claude shows the balanced table and confirms that the plug, the balancing figure, is correct. Sign-off is needed before the operating model.
2. **Operating Model / Projections.** Claude presents the projected P&L, confirms that growth rates and margins look right, and obtains sign-off before the debt schedule.
3. **Debt Schedule.** Claude shows beginning and ending balances and interest, confirms the waterfall logic, and gets sign-off before returns. The skill's verification checklist tests this schedule for opening balances that tie to sources or the prior period, interest on the appropriate balance (typically the beginning one), paydowns that respect available cash and priority, ending balances that cannot go negative, and totals that sum the tranches correctly.
4. **Returns.** Claude displays the cash flow series with the IRR (internal rate of return) and MOIC (total proceeds over total investment) outputs, confirms signs and ranges, and gets sign-off before the sensitivity tables. The investment should be negative, proceeds positive, exit/terminal values correct and formula ranges complete, since bad signs or partial ranges produce return errors.
5. **Sensitivity Tables.** Claude shows that each cell varies and confirms that the base case lands where expected.

Errors found along the way are fixed before the next section begins. An unclear template structure calls for a question, and requirements that conflict with the template call for confirming the user's preference. A finished model is never presented without these check-ins; in the skill's words, "it's faster to catch a wrong cell reference at the source than to trace it backwards from a broken IRR."